A newsroom's fact-checking assistant has a function named `rebuild_conversation()` that runs only on errors. An editor then asks for a feature that discards one of Claude's responses, and the developer wonders whether that needs separate machinery.

It can share the function. The assistant uses async tools on Claude Messages API message threads (beta, header `message-threads-2026-08-12`), where replaying means sending the full conversation from your own copy with `"thread": {"type": "create"}`. Replay has two jobs here.

The first is recovery: a continue request that sends a tool result returned a 404 `thread_not_found`, so the new create request includes that result. The second is changing an earlier message. After a response that you leave out, the `user` message you sent last has to change, but a thread is append-only and a later request can't alter it. Edit your own copy, then replay it in a new thread.